**Hard-coding what the guidance looks like**

A wine-cellar inventory app displays the tips that its stocking agent gets from Claude Opus 4.8. Those tips arrive as readable text today, and a reviewer asks whether the branch for hidden content can be deleted as dead code.

It should stay. In Claude Managed Agents (beta), the advisor is a model the agent consults mid-turn, and whether a client can read the advice is that model's policy. The policy can change with no change to the API. Code that handles `agent.thread_message_received` events should therefore cope with both `text` and `redacted` blocks. The hidden form arrives as a placeholder:

```json
[{"type": "redacted"}]
```

The block type travels one way only. A client that puts a `redacted` block into an event it sends gets a 400 validation error, so the app must not echo stored placeholders back. Advisor models aren't available on Amazon Bedrock.